Bundle endpoints are the part of the Claude Tag API that works with Bundles, the named sets of access attached to Slack channels or workspaces for Claude. They list Bundles, get one, update one, attach it, and detach it. Changes to a Bundle record events in the Claude Tag Activity Feed. Creating a Bundle is done in claude.ai by organization owners and Claude Tag admins, who can delete one only there. The API is in beta for Claude Enterprise organizations only.